**I have tens of thousands of prompts to run through Claude and nobody is waiting on the answers. Is there a cheaper way than calling the Messages API one by one?**

Yes, use the Claude Message Batches API. You submit a group of ordinary Messages API requests to `POST /v1/messages/batches`, and the platform works through them asynchronously instead of answering each call on the spot. In exchange for waiting, you pay 50% of standard prices. That makes it a good match for a backlog like yours, where no user needs an immediate reply. In the Anthropic Go SDK, the service is available as `client.Messages.Batches`, and you submit work with its `New` method.